Four tools appear in the Claude marketplace listing for one invoicing plugin: `ZohoMCP_listTools`, `ZohoMCP_getSchema`, `ZohoMCP_getFeatures` and `ZohoMCP_executeTool`. Together they make up the tool set of the Zoho Invoice MCP connector, which the listing presents as a way for AI assistants to manage invoicing and payment data using natural language.